`AnthropicClient` defers its search for an environment credential until the client is first used, in the Anthropic C# SDK v13 for Claude API version `2026-10-21`. This matters when no credential is passed in code and `ANTHROPIC_PROFILE` names a profile that doesn't exist. The resulting exception now comes from the first request instead of from the constructor.